# Timeline: a Below-tier student's path through a differentiated math lesson

This sequence follows the math reference of Anthropic's `k12-lesson-differentiation` skill, which Claude applies when tiering a lesson into Below, At and Above worksheets.

**Top of the page.** A vocabulary box or sentence supports may sit here. These header-level supports fall outside the cap of 1–2 embedded scaffolds per problem, as do teacher-side supports like conferring prompts and manipulatives on request. Embedded scaffolds (an organizer, sentence support or hint text printed on every problem) are the ones counted.

**Problem 1, Scaffolded.** Rule R7 orders problems by rising cognitive demand and permits up to 2 embedded scaffolds here. Acceptable supports include a sentence frame ("I know ____ and ____. The part I don't know is ____."), a visual organizer matched to the concept, a manipulative or concrete prompt bridging to the abstract task, a word bank for vocabulary but not for choosing the answer, and reduced complexity with an explicit transfer step back to the original problem.

**Problem 2, Guided.** The limit falls to 1.

**Problem 3 onward, Independent.** No embedded scaffolds remain.

**Along the way.** The teacher plan holds per-level misconception notes, each with an error pattern, a teacher prompt and a small-group signal, drawn from the Learning Commons Knowledge Graph when available.

**Finishing early.** The student turns to the anchor activity.

**Exit ticket, Mastery check.** It carries 0–1 embedded scaffolds. A tiered exit ticket or a mid-lesson prompt serves as the formative check, and "monitor students" does not.

**Afterward.** The plan's flexible-grouping language lets tier assignments be revised. The formative check, anchor activity, grouping language and misconception notes are the four elements that rule R5 requires in every differentiated lesson.